**Held wait calls and the prompt cache**

A wait call is Claude's use of the wait tool (type `wait_20261101`) to wait for the result of an async tool call in the Claude API, on a model that supports async tools. Your application can hold the call, leaving it unanswered for a while. A wait that outlasts the prompt cache's lifetime loses the cache. The length of each hold is up to your code, since the API enforces neither `max_wait_seconds` nor `timeout_seconds`.